"Give me exact values, not 'let it through,'" the gateway engineer at a marina-management software firm writes back. The firm has decided that its decrypting gateway will examine everything, including the link that Claude uses to call the berth-reservation tools.

In a Claude Enterprise MCP tunnel, the tunnel client connects over WebSocket to `elm.relay.anthropic.com` and `maple.relay.anthropic.com`, and all calls share the connection. A forward proxy that inspects all connections must do four things for those two hostnames:

- Permit the WebSocket upgrade over HTTP/1.1.
- Leave the `Authorization` and `X-Relay-*` headers unchanged as it passes them.
- Accept binary messages as large as 128 KiB.
- Send on every binary message, ping, and pong without adding delay.

The engineer should also know that this mode lets the proxy read both tokens and send its own requests to the MCP servers.